A scheduled run in Claude Managed Agents that hits a rate limit leaves its deployment unpaused, since that failure is recoverable. An unrecoverable error has a different effect: if the run fails because its environment or a subagent was archived, the deployment pauses automatically. That automatic pause and a pause that you request are both reported by the same beta webhook event, `deployment.paused`.